**`budget=None` on `sessions.update` (Claude Managed Agents)**

In the Anthropic Python SDK, passing `budget=None` to `client.beta.sessions.update` removes the budget, the enforced spend cap, from a Claude Managed Agents session. From then on the session is uncapped, and the returned object's `budget` field reads `None`. The removal is permanent, since a session with no budget cannot gain one. Budgets use the `managed-agents-2026-04-01` beta header, and the `budget` parameter needs `anthropic>=0.121.0`. In the code, `session` is an existing session that has a budget.

```python
import anthropic

client = anthropic.Anthropic()
BETAS = ["managed-agents-2026-04-01"]

uncapped = client.beta.sessions.update(session.id, budget=None, betas=BETAS)
print("budget:", uncapped.budget)  # budget: None
```